**Sentry's httpx integration shows none of my Claude API calls**

*We have Sentry's `httpx` integration turned on, yet requests from the Anthropic Python SDK never appear. I figured anything HTTP would be captured. What's going on?*

That integration works by patching the `httpx` package, while the SDK sends requests with `httpx2`, an API-compatible fork. By default the patch never sees them. OpenTelemetry's `HTTPXClientInstrumentor` and the mocking tools `respx` and `pytest-httpx` have the same blind spot.

The fix is a single call at startup:

```python
import httpx2

httpx2.alias_httpx()
```

From then on, `import httpx` resolves to `httpx2` across the whole process, which lets these tools see the SDK's traffic. Order matters: call it once, and do it before any code has imported `httpx`.